**My understanding is that the legal-hold skill in Anthropic's litigation-legal plugin covers a hold's whole life, not just the first notice. Correct?**

That's right. In the Litigation Counsel Plugin from the claude-for-legal repository, **legal-hold** can issue a hold, refresh it, release it, or give a status report on holds. You choose the action with a flag after the matter's slug, the short name used for its folder:

```
/litigation-legal:legal-hold [slug] [--issue/--refresh/--release/--status]
```

The skill writes the hold notice as a `.docx` file and updates the `legal_hold` fields in the portfolio log, `_log.yaml`. Issue, refresh and release notices are kept in the matter's folder as `legal-hold-v[N].docx`.